**Why a browser opens and the app listens locally**

A user launches Claude Desktop on 3P for the first time, clicks a button, and the system browser opens a standard Google consent flow. While the user completes that flow, the app waits for the redirect on a loopback address, meaning one that points back to the user's own device. This behavior belongs to in-app Google sign-in for Google Cloud's Agent Platform (formerly Vertex AI), and the button sits on the **Sign in with Google Cloud** page, which needs both OAuth client keys (`inferenceVertexOAuthClientId` and `inferenceVertexOAuthClientSecret`).